**Q: I'm reviewing a skill for Anthropic's small-business plugin that announces it was built for one country's tax regime. Doesn't that break the neutrality rule, so the line should come out?**

It doesn't break the rule, and the line should stay. The plugin's connector neutrality rule (`shared/connector-neutrality.md`) bars skills from ranking vendors within a category, such as placing one accounting ledger above another. Honesty about scope is explicitly listed among the things the rule does not change. A skill built for one country's tax regime says so, following `shared/currency-and-locale.md`. The neutrality rule classifies that disclosure as a scope statement, not a vendor ranking: it describes what the skill covers and expresses no preference among connectors.